Midway through a Claude Managed Agents (beta) session, a developer may realize that the agent needs a different GitHub repo than the one it was given. The running session cannot be switched to another set of repositories, because mounts last as long as the session does. The fix is a new call to `client.beta.sessions.create()` whose `resources` array holds the `github_repository` entries now wanted.